**Server won't start after I set `serve: true`**

*Added `risk_detection.serve: true` to my self-hosted Claude Managed Agents settings. Now no startup. What do I check?*

Setting `serve: true` yourself makes three conditions block startup. Go through them in turn:

1. `risk_detection.retention_age`, which controls how long reviews and past checks are kept, is under `672h`.
2. Your settings file has a `mail` section in which only one credential is set: `mail.username` without the password, or the password without `mail.username`.
3. The server is set up for several tenants, where risk detection isn't available.

Any one of these is enough. For the first, raise the value to at least `672h`. For the second, correct the half-set credentials. Apply the change once the file is edited.